# Letter to a teammate on their first week with our agents repo

Hi Priya,

Welcome aboard. Our Claude Managed Agents definitions are files in this repository, and `ant apply` (from Anthropic's `ant` CLI, version 2.18.0 or later) syncs them to the API. Four things will save you trouble.

The file `claude-lock.json` at the repo root maps each resource file to its ID. `ant apply` writes it on the first run, in whichever directory the command is run, and later runs read it to update the same resources instead of making duplicates. Please run from the root and commit the file.

When one file needs another, write a path relative to the file you are editing. The nightly deployment's frontmatter contains:

```yaml
agent: ../agents/summarizer.md
environment_id: ../environments/cloud.yaml
```

An agent names a skill the same way, as in `skills: [../skills/pr-summary]`. If the resource you need isn't managed by our files, give its ID, such as `agent_01...` or `env_01...`. Any other value goes to the API exactly as you typed it.

You may be tempted to prototype in the Console and write the file afterwards. `ant apply` can't adopt a resource made that way, nor one created through an SDK or with `ant beta:agents create`. Applying a file that describes it gives you a second resource next to the first. If the agent is meant to live in the repo, begin with the file; if you only need to point at an existing one, use its ID.

Finally, three kinds of thing stay outside `ant apply` altogether: sessions, uploaded files and credentials. Our application code creates sessions through the SDK, using the IDs recorded in `claude-lock.json`.

See you at standup,
Daniel